Setting the effort level on a Claude request in Java cannot be done by calling `.effort()` on the message params builder, since no such method exists on `MessageCreateParams.Builder`. The Claude Java SDK places the setting one level down. The working route is `.outputConfig(...)` with an `OutputConfig` whose own builder takes the effort value:

```java
MessageCreateParams params = MessageCreateParams.builder()
    .model("claude-opus-5-6")
    .maxTokens(16000L)
    .outputConfig(OutputConfig.builder().effort(OutputConfig.Effort.HIGH).build())
    .addUserMessage("What is the capital of France?")
    .build();
```